**How a deployment's per-session spending cap is measured**

A spending cap on a Claude Managed Agents deployment applies to each session the deployment creates, and it is measured at list price. Negotiated discounts are ignored in that calculation, which means the cap fires at or before the actual charge. The Anthropic Terraform provider reports the cap as `budget.limit.max_list_cost` in the `anthropic_beta_deployments` data source. Deployments with no budget set have no `budget` value.

```hcl
data "anthropic_beta_deployments" "all" {}

output "caps" {
  value = {
    for d in data.anthropic_beta_deployments.all.items :
    d.id => d.budget.limit.max_list_cost if d.budget != null
  }
}
```